A Claude Code cloud session is a Claude Code session that executes on cloud infrastructure instead of on the user's own machine. Two kinds of infrastructure can host it. The default is infrastructure that Anthropic manages. The alternative is the organization's self-hosted environment, which runs the session when the session is routed there. Cloud sessions are offered on Pro, Max, Ultra, and Team plans, and to Enterprise users whose seat includes Claude Code.